Permission mode, in the Claude Desktop Code tab, determines how much autonomy Claude has in a session. It can be set from two places: the mode selector in the row under the prompt box, or the Permission mode option found in the prompt box's + menu. The model picker, which selects the model for the session, is located toward the right end of that same row.